**Where to ask Claude when teammates should build on the work**

Some work needs the team's tools and should stay open for colleagues to view, fix, and pick up later. A request like that might seem to fit in several places, but one of them has an added benefit: the things Claude learns there go on to help every member. In Claude Tag that place is the public channel, and it is the preferred option whenever more than one location would do.